`event_start` announces that a previewed event has begun generating in Claude Managed Agents (beta), and it carries that upcoming event's `type` and `id` (`Type` and `ID` in C# and Go). Its counterpart, `event_delta`, supplies incremental content for a previewed event and points to it with `event_id`, which is `eventId` in Java, `eventID` in PHP and `EventID` in C# and Go. These two event delta types are stream-only, are never persisted, and appear on connections that opt in with `event_deltas`.